Request validation, rather than preserved-thinking binding, is what fails when a Claude model rejects the `thinking` configuration sent to it after a mid-conversation switch. The Claude API returns a 400 whose text names the field. Such an error does not concern the binding of the `thinking` blocks to the conversation. Keep the same `messages`, and choose a `thinking` setting and message shapes that each model in the route accepts.